**Our DBA wants to review the schema before I adopt the Agent SDK's Postgres session store example. I assumed it's one row per session?**

It is one row per transcript entry. The reference `PostgresSessionStore` for the Claude Agent SDK for TypeScript uses this table and index:

```sql
CREATE TABLE claude_session_entries (
  id          BIGSERIAL PRIMARY KEY,
  project_key TEXT NOT NULL,
  session_id  TEXT NOT NULL,
  subpath     TEXT,               -- NULL = main transcript
  entry       JSONB NOT NULL,
  created_at  TIMESTAMPTZ NOT NULL DEFAULT NOW()
);
CREATE INDEX claude_session_entries_key_idx
  ON claude_session_entries (project_key, session_id, subpath, id);
```

The `BIGSERIAL` column `id` orders entries within each `(project_key, session_id, subpath)` key, and a NULL `subpath` marks the main transcript. Tell your DBA that the table grows unbounded, so it needs a retention job (`DELETE WHERE created_at < ...`), and that the adapter is reference code, not maintained for production.